In a bike-rental backend, a maintenance log generated by Claude's code execution tool gets written to a temporary path, reopened, read into a variable and then removed. The developer would like to drop the detour through the disk.

The object that the Files API returns from `client.files.download(...)` in the Python SDK can hand over its contents directly. Call `read()` for bytes or `text()` for text:

```python
file_content = client.files.download("file_011CNha8iCJcU1wXNR6q4V8w")
log = file_content.text()
# or, for bytes: data = file_content.read()
```

Both names are methods, so the parentheses are required; `file_content.text` without them does not return the log. The download is possible only for files created by the code execution tool or skills, never for files that the developer uploaded. The Files API requires SDK 0.124.0 or later and is unavailable on Amazon Bedrock and Google Vertex AI.